**Q: I'm fairly new to all this, and a colleague mentioned the Google Cloud BigQuery connector in the Claude marketplace. My understanding is that it's meant to feed analytical data to agents so they can act on it. Have I got that right?**

Yes, that matches how it is described. According to its Claude marketplace listing, the Google Cloud BigQuery connector integrates analytical data into agent workflows. It does this by connecting your agents with BigQuery, so that actionable insights are provided directly to the agents themselves. The goal the listing states is better business outcomes; its own words are "to achieve superior business results." That outcome is the listing's claim about what the connection is for.